**We picked our Claude effort level months ago after a proper sweep. Is that a one-time job?**

The result holds only for the workload and the model you measured. An effort curve, the relation between `output_config.effort`, pass rate and cost, is specific to both, so a change in either can move the best setting.

Three events call for a new sweep on the Claude API: a model migration, a major prompt change, and a shift in the workload. To make the rerun practical, keep the sample requests and the outcome check that decides whether a task passed, and store them in the location your sweep report names so that the next person can find them.